**Troubleshooting entry: `Google Cloud authentication failed` in Claude Code**

**Symptom.** Claude Code, running against Google Cloud's Agent Platform, prints a message like this one:

```text
Google Cloud authentication failed · refresh your Google Cloud credentials (application default sign-in, or the key file in GOOGLE_APPLICATION_CREDENTIALS) and retry · if credentials are current, check GCP IAM permissions and Vertex AI model access · API Error: 403 ...
```

Your wording may differ. The middle part is an action hint that changes with your setup, and only the opening words `Google Cloud authentication failed` stay the same.

**Meaning.** Agent Platform answered with HTTP 403. It uses that status to deny authorization, not to report expired credentials. In most cases the identity you authenticate with lacks an IAM permission, or the model has not been enabled for your project.

**Two cases to rule out first.**

- When the hint says credentials are managed by this environment, the credential belongs to the app that launched Claude Code. The checks below don't apply, so retry or contact your administrator.
- When you have set `CLAUDE_CODE_USE_ANTHROPIC_GOOGLE_CLOUD`, use the steps for Claude Models on Google Cloud (Anthropic managed) in place of the ones below.

**Fix.**

1. Verify that the required IAM roles are granted to the identity you authenticate with.
2. Verify that the model is enabled for your Google Cloud project.

**Older versions.** Before v2.1.273, Claude Code displayed the same 403 as the generic `Please run /login` or `Failed to authenticate` message. That generic message can't refresh Google Cloud credentials.